Mei has built a kiosk app for a bicycle shop on top of the Model Context Protocol (MCP). The first release can show fill-in forms that a server asks for, and the next release will also handle web links. She wants each release to tell servers exactly which of the two it handles.

The `elicitation` field of `ClientCapabilities` covers this in MCP 2026-07-28. It is present if the client supports elicitation from the server, and it has two optional sub-fields, `form` and `url`. For the first release, an empty object implicitly declares form mode only:

```json
{
  "elicitation": {}
}
```

The empty object does not mean both modes. For the second release, Mei names form mode and URL mode explicitly:

```json
{
  "elicitation": {
    "form": {},
    "url": {}
  }
}
```